`BetaEligibilityListFile` is the type of the `file` field on each eligibility list version returned by the Claude API's beta List Eligibility Lists endpoint, `GET /v1/user_profiles/eligibility_lists`, which is restricted to Anthropic-approved platforms. It exists for checking a downloaded copy of that version's file. `sha256` holds the SHA-256 of the file's bytes as 64 lowercase hexadecimal characters, and `size_bytes` holds the file's length in bytes.

```json
"file": {
  "sha256": "9f86d081884c7d659a2feaa0c55ad015a3bf4f1b2b0b822cd15d6c15b0f00a08",
  "size_bytes": 5641440
}
```